`ai-tool-handoff`, a skill in the corporate-legal plugin of Anthropic's `claude-for-legal` repository, loads its settings from "AI-assisted review" in the practice-level file `~/.claude/plugins/config/claude-for-legal/corporate-legal/CLAUDE.md`. It reads four things there: the tool in use (Luminance, Kira or none), the clause types the tool is used for, the trust level (use as-is, spot-check or full re-review), and the handoff process (who loads, who QAs the output). If the file says there is no AI tool, the skill is a no-op and everything goes directly through `diligence-issue-extraction`.